Before it lists any machines, a stored floor layout in Anthropic's claude-for-manufacturing plugin records its own version, the contract version, where the drawing came from, the drawing's proportions, how well it was read, the plant's areas and who confirmed it. Each of those seven items has a required header line in the contract `floor-layout.md`. In the same order they are `Layout version`, `Contract version`, `Drawing`, `Aspect`, `Read`, `Zones` and `Confirmed by`.